After one bad click, a sports-club court scheduler never acts again. Claude keeps proposing browser actions on later turns, and the TypeScript loop skips them all because its failure variable was declared once, above the outer loop.

The scheduler drives the browser toolset from the Anthropic TypeScript SDK (beta) without the tool runner. The stop-at-first-failure rule of Claude's browser use tool covers one turn, so the flag starts as false for each turn's calls. Failure is read from the `is_error` field of the result that the driver, `browser`, produces:

```typescript
let failed = false; // inside the turn loop
for (const call of calls) {
  if (failed) {
    results.push({
      type: "tool_result",
      tool_use_id: call.id,
      toolset_name: call.toolset_name,
      content: "Not executed: an earlier action in this turn failed.",
      is_error: true
    });
    continue;
  }
  const result = await browser.toolResult(call);
  failed = result.is_error === true;
  results.push(result);
}
```

The Python SDK equivalent is `failed = bool(result.get("is_error"))`.